**A read-only marketplace inventory in Python**

An inventory job that only looks at plugin marketplaces in a Claude Enterprise organization can run on an Enterprise Admin API key with `read:plugins`. Fetching a known marketplace by ID goes to `GET /v1/organizations/plugin_marketplaces/{marketplace_id}` in the Plugins API, exposed in the Python SDK as `retrieve`:

```python
client = anthropic.Anthropic()

marketplace = client.organization.plugin_marketplaces.retrieve(
    "marketplace_01Lp8uM5qS1yG6tV3aW4kQ7r"
)
print(f"name: {marketplace.name}")
```

Enumerating them all goes to `GET /v1/organizations/plugin_marketplaces`, which is `client.organization.plugin_marketplaces.list(...)`; a `for` loop over it fetches more pages as needed.